**The published sandbox image: base, tools and run mode**

The published sandbox image of `cma-sandboxes`, Anthropic's Helm chart that gives each Claude Managed Agents (beta) session its own pod on a Kubernetes cluster, is built on Alpine Linux. It ships four tools: `bash`, `curl`, `jq`, and the `ant` CLI. The chart starts it as a non-root user and makes its root filesystem read-only. Because of those two settings, the toolset is fixed while a session runs, and the agent has no way to install further packages.